**Angle bracket escaping for Claude tool results (Python)**

Angle bracket escaping replaces `<` with `&lt;` and `>` with `&gt;` in third-party text before an application puts that text in a Claude API tool result. It lowers the risk from prompt injection without removing it. The step should be skipped for text that Claude must see exactly, such as source code that it edits. In Python:

```python
def escape_brackets(text: str) -> str:
    return text.replace("<", "&lt;").replace(">", "&gt;")
```